The newsroom tools team at a publisher compares two numbers: the channels that editors see in Slack, and the channels in a report on Claude's configuration. The report is far shorter, even though the script reads every page of results.

The report uses List Slack Channels in the Claude Tag API, a beta for Claude Enterprise organizations. It sends Slack's own workspace ID, taken from `slack.workspace_id`, and sets `include_inherited` to `true` so that inherited values are included. The shortfall is expected: channel lists hold only channels that are set up in Claude Tag, so they aren't a directory of the workspace. The team should present the rows as set-up channels and add each workspace's settings from List Slack Workspaces, because every unlisted channel stores no settings and follows its workspace.